`/export [filename]` exports the current Claude Code conversation as plain text. Given a filename, it writes directly to that file; on v2.1.327 or later, it refuses a file that already exists. Run with no filename, it opens a dialog where you choose between copying the text to the clipboard and saving it to a file.

```
/export conversation.txt
```